Helm finished without complaint, yet a food-delivery startup's menu-translation agent has no servers running. The team lets Kubernetes adjust the server count automatically and had stopped all servers before upgrading.

This is expected in self-hosted Claude Managed Agents. When servers are autoscaled on Kubernetes and were stopped for an upgrade, a rollback or a restore, the server's usual `helm upgrade` command leaves them at zero replicas. Starting them takes two consecutive runs of that command, and the first one adds these options:

```bash
--set server.autoscaling.enabled=false --set server.replicas=2
```

They switch autoscaling off and request two servers. Should that run fail, every retry has to include both options too. Once the servers are ready, the team runs the command again without the options to turn autoscaling back on, at which point the number of servers briefly drops to one.